"Can I sign us up myself?" a postdoctoral researcher in an astronomy group asks after hearing that labs can get Claude free or at a discount. She does not lead the group, and her professor is away at a telescope for the week.

The offer she heard about is the Claude Team plan for scientists, which Anthropic announced on Aug 27, 2026. To qualify, the applicant must be a principal investigator, the researcher who leads a lab, or hold an equivalent role, and must be at an academic or nonprofit research institution. Since the postdoc does not hold such a role, the professor is the one who needs to qualify.

The order of steps is fixed. The professor is verified first. Once that verification is done, the professor can add the researchers in the lab, the postdoc among them.